Three Google Cloud projects are linked to the Anthropic organization of a crossword-construction toolmaker. Two were created last week, and the third dates from an earlier experiment with Claude. The team wants retained traffic kept in its own bucket and has inspected only one project.

Under Enterprise Frontier Safeguards (EFS), a beta known as Preview on Google Cloud, Google's data retention and data sharing settings must be off for Claude models in every project you linked. If either is on in a project, Anthropic can retain that project's requests outside your bucket. The two new projects need no action, because both settings start off. The older project is the one to check, and to change wherever either setting is on. One exception applies before any change: a platform that uses the Cyber Verification Program asks its Anthropic account team before altering either setting.